The maker of a tide-table app for kayakers has a carefully tested renderer for the output of Claude's sandboxed commands. She wants the newest sandbox release but expects to rebuild that renderer first.

No rebuild is needed. Her app uses the Claude API's code execution tool at `code_execution_20250825`, and that version, `code_execution_20260120` and `code_execution_20260521` all return the same documented response blocks. Switching among these three current versions means editing the `type` string. With the Python SDK and Claude Opus 5.6:

```python
client = anthropic.Anthropic()

response = client.messages.create(
    model="claude-opus-5-6",
    max_tokens=4096,
    messages=[{"role": "user", "content": "Interpolate hourly heights between 1.2 m at 06:00 and 4.8 m at 12:00"}],
    tools=[{"type": "code_execution_20260521", "name": "code_execution"}],
)
```

This sameness covers the current versions only. The legacy Python-only `code_execution_20250522` returns a different type, `code_execution_result`, so leaving that version does call for a look at the parsing code.